**Scoping a request: "Let Claude read the acquired company's code, but not write to it"**

After an acquisition, an engineering lead asks for read-only access in a Claude Tag Bundle to code kept in three places. The administrator uses the Claude Tag API, a beta for Claude Enterprise organizations only (beta header `experimental-claude-tag-2026-10-21`).

She starts by fetching the Bundle and finds no repositories on it. That is normal: the `beta_claude_tag_bundle` object on `beta/organization/claude_tag/bundles` carries a name, a description, and instructions, and leaves out the access that the Bundle grants. Read-only repositories belong in the list `read_only_repositories` (`readOnlyRepositories` for Java and PHP, `ReadOnlyRepositories` for C# and Go).

**Place 1: the github.com organization `fernbank`.** This can work. The organization needs Claude's GitHub App installed and a connection in claude.ai, and the installation must not be suspended. The App reaches only what its installation covers, so she checks that `billing` and `ledger` are included. She then lists `fernbank/billing` and `fernbank/ledger` one by one, because the read-only list has no wildcard form.

**Place 2: an organization on a GitHub Enterprise host.** It would count as connected once the host is set up in claude.ai and the organization has that host's GitHub App installed, with reach again set by the installation. Read-only access is still unavailable, as that list names github.com repositories only. Host-prefixed entries go in the write access list, which the lead ruled out.

**Place 3: the founder's personal github.com account.** A personal account isn't a connected GitHub organization.

Her answer: two entries for place 1, and none for places 2 and 3 under the read-only condition.